A county has formed an emergency planning team, and its director wants a Claude workspace separate from the other departments. Beatriz, who administers the deployment, wants to know what to gather before she sits down to build it.

In Claude for Government, that workspace is an organization, and a tenant administrator creates it on the Organizations page by expanding the **Add organization** section. Beatriz provides a **Name**, a **Primary Owner email (optional)** and a **Billing account**, which is where the organization's credits and seats come from. She should settle the name carefully, since renaming means contacting Anthropic. The new organization appears in the list immediately, and she can click through to its organization admin view. People cannot use it yet: it still needs a routing rule on the Identity and access page and seats.